**How do I get a flagged plugin's files, and must I re-download them nightly?**

*New to the Claude Enterprise Plugins API, and our reviewers want to read the actual contents.*

Download the archive of the served version, the one members are getting:

```
GET /v1/organizations/plugins/{plugin_id}/versions/{served_version_id}/content
```

If an unserved version also meets one of your flagging tests, download it too by putting its ID where `{served_version_id}` goes.

Nightly re-downloads are mostly unnecessary, because the files in a version never change. Once you have reviewed a version, you can skip it, with one exception: if its `content_scan` (the scan result) has changed since your review, don't skip it.